Bug hunting in Anthropic's code-review plugin stays inside the change under review and is divided in two. One reviewer looks for security issues, incorrect logic and similar problems that fall within the changed code. The other works from the git diff alone, reporting significant, obvious bugs while ignoring nitpicks, likely false positives and anything that would need outside context to validate. These are agent 4 and agent 3 respectively, the two Opus bug agents of `/code-review` in anthropics/claude-plugins-official.